A self-hosted sandbox in Claude Managed Agents (beta), selected with `config: {type: "self_hosted"}` on the environment, divides the work between two places. Anthropic continues to run the agent loop. The `bash` tool, file operations and code execute in a container under your control. The link to that container is a worker that polls outbound.